A print-on-demand shop's Go backend keeps two parsers for uploaded artwork records, one for the SDK's beta file calls and one for the regular calls, because the responses had different shapes.

From Go SDK 1.68.0, one parser is enough. On August 27, 2026, that release changed `client.beta.files` and `client.beta.skills` so that they stopped sending the `files-api-2025-04-14` and `skills-2025-10-02` beta headers. They now return the same shapes as `client.files` and `client.skills`. The change also shipped in Python SDK 1.2.0, TypeScript SDK 0.122.0, Java SDK 2.59.0, Ruby SDK 1.67.0, and C# SDK 12.44.0.

One check comes before deleting the old parser. Requests that still send those beta headers keep receiving the beta shapes, so any code that adds `files-api-2025-04-14` or `skills-2025-10-02` itself must drop the header first.